**Tools to look for after Zoom MCP setup**

`recordings_list`, `search_meetings`, `get_meeting_assets` and `get_recording_resource` are the four tools that the Zoom plugin's OAuth setup guide uses to verify the main Zoom MCP (Model Context Protocol) connector: the user confirms that the client can see them. The dedicated Zoom Docs server has its own check with two other tools, `create_file_with_content` and `get_file_content`, which the client should likewise be able to see.